# Side by side: task budgets on the two Microsoft Foundry hostings

Microsoft Foundry appears twice in task budget support, once hosted on Anthropic and once hosted on Azure. A task budget is an advisory token allowance that a Claude model paces against over an agentic loop. Both hostings offer it in beta through the Messages API, yet they cover different models.

| Model | Hosted on Anthropic | Hosted on Azure |
| --- | --- | --- |
| Claude Fable 5.2, 5.1, 5 | Listed | Not listed |
| Claude Mythos 5.2, 5.1, 5 | Listed | Not listed |
| Claude Opus 5.6 | Listed | Not listed |
| Claude Opus 5.5, 5, 4.8 | Listed | Listed |
| Claude Opus 4.7 | Listed | Not listed |
| Claude Sonnet 5.6, 5.5 | Listed | Listed |
| Claude Haiku 5.5 | Listed | Listed |

The "Not listed" rows add up to eight models. Claude Models on Google Cloud has no comparable split, since its Anthropic managed and Google managed offerings carry identical lists.

In the Opus family, the Azure hosting misses both ends of the range. Claude Opus 5.6 at the top and Claude Opus 4.7, the lowest-numbered Opus with task budget support, are each listed on every other supported platform: the Claude API, Claude Platform on AWS, both Google Cloud offerings and Foundry hosted on Anthropic. The middle three, Claude Opus 5.5, Claude Opus 5 and Claude Opus 4.8, are listed on all of the platforms.

Sonnet and Haiku are unaffected by the hosting choice. Claude Sonnet 5.6, Claude Sonnet 5.5 and Claude Haiku 5.5 have task budget support on every supported platform, and they are the only Sonnet and Haiku models listed.